Grace, an event planner, finishes dozens of small jobs in the run-up to a conference. She likes seeing recent progress but doesn't want months of crossed-off lines burying her current work.

The productivity plugin from anthropics/knowledge-work-plugins addresses this in the conventions of its task-management skill. Completed tasks move to the Done section of `TASKS.md`, the task file that Claude and the user share, and the skill says: "Keep Done section for ~1 week, then clear old items."

The period is approximate, about one week rather than a fixed number of days. Each completed task is written as `- [x] ~~Task~~ (date)`, so the completion date shows how old an item is. Under this convention, a venue deposit Grace marked done two days ago stays visible, while one finished three weeks ago is an old item to clear.